**Q: Odd one. My stream reports `session.status_idle`, I archive the Claude Managed Agents session on the very next line, and I get a 400. What's going on?**

That's a race. Even after the event stream has yielded `session.status_idle`, the server-side status field on the session record can briefly still read `running`, and an immediate `archive()` call returns a 400. Code that streams and then archives right away should first poll `sessions.retrieve` until the status field settles.

The Claude Cookbook ships a helper for this in its `utilities.py`, named `wait_for_idle_status`, which does that polling. With the Python SDK's beta namespace, where `client` is `Anthropic()`:

```python
from utilities import wait_for_idle_status

wait_for_idle_status(client, session.id)
client.beta.sessions.archive(session.id)
```

Archiving marks the session as finished.